**Five misconceptions about `MessageParam` in PHP and Ruby on Claude API version `2026-10-21`**

In the Claude PHP SDK for this version and in Ruby SDK v2, messages come in three classes: `UserMessageParam`, `AssistantMessageParam`, and `SystemMessageParam`.

**"Ruby code must switch to the new classes."** It has three options. Hashes work as before, and both of these lines return a user message instance:

```ruby
Anthropic::MessageParam.new(role: :user, content: "Hello, Claude")
Anthropic::UserMessageParam.new(content: "Hello, Claude")
```

**"`MessageParam.new` in Ruby takes whatever it took before."** It takes keywords only, so a hash goes in as `MessageParam.new(**hash)`. An absent `role:`, or one outside the three roles, raises an `ArgumentError`.

**"The old name is still fine as a type."** In PHP, `instanceof MessageParam` is false, and a parameter or return type that names it causes a `TypeError`. Declare `UserMessageParam|AssistantMessageParam|SystemMessageParam`. In Sorbet, `Anthropic::MessageParam` rejects instances, so use `Anthropic::MessageParam::Variants` (beta: `BetaMessageParam::Variants`), and take `OrHash` from a role class because `MessageParam::OrHash` is gone. In RBS, that name has no `role` or `content`, so use `Anthropic::Models::message_param` (beta: `Anthropic::Models::Beta::beta_message_param`).

**"PHP's builder methods are still on `MessageParam`."** `MessageParam::fromArray()` and `(new MessageParam())->withContent()` throw "Call to undefined method". They belong to the role classes, each of which sets `role` itself.

**"`withRole()` is how PHP changes a message's role."** To give a message another role, build the class for that role. `withRole()` accepts only the string and throws a `TypeError` for a `Role` enum case. Arrays are more forgiving: a `Role` case as `'role'` still runs, though PHPStan reports it, so write the string there too.